**Formatter and linter rows in the claude-automation-recommender quick reference**

The claude-automation-recommender skill, part of the claude-code-setup plugin, has a quick reference table titled "Detection → Recommendation" that pairs what Claude finds in a project with a Claude Code hook to suggest. Hooks are commands that run automatically in response to Claude Code events. Three rows concern formatters and linters. A Prettier config leads to an auto-format hook on Edit/Write. An ESLint config leads to an auto-lint hook on Edit/Write. A Ruff or Black config leads to a hook that auto-formats Python.